A travel agency's developer is asked to pull last month's fare summaries, which an agent had Claude prepare every morning. The agent has since removed the recurring job while tidying up. The developer retries his requests, but the conversations no longer come back.

Retrying will not help. When a user deletes a scheduled task, the sessions that its runs started are deleted too, and they cannot be recovered through the Compliance API. The remote session endpoints, which give Claude Enterprise organizations read access to sessions in the cloud, do not return a session after it is deleted.

If the agency exported those transcripts earlier, that copy is the place to look. For Cowork scheduled tasks that still exist, the developer can list their cloud runs through the remote session list now and save the transcripts he wants before a task is deleted.